**Javadoc on tool classes: does Claude see it?**

*I wrote thorough comments above my tool class and its fields. Is that where tool descriptions come from in the Anthropic Java SDK?*

Descriptions go into the tool's JSON schema through two annotations. `@JsonClassDescription` goes on the tool class and explains when and how to use the tool. `@JsonPropertyDescription` goes on an individual parameter and gives a detailed description of it. Move the useful text from your comments into these annotations:

```java
import com.fasterxml.jackson.annotation.JsonClassDescription;
import com.fasterxml.jackson.annotation.JsonPropertyDescription;

@JsonClassDescription("Look up shipping status when the user asks where an order is")
static class TrackOrder {

    @JsonPropertyDescription("The order number, e.g. A-1042")
    public String orderNumber;
}
```

Register the class with `addTool(TrackOrder.class)` on the builder of the beta `MessageCreateParams` class, in `com.anthropic.models.beta.messages`. The SDK derives the schema from the class.